After someone sends a message to an AI, there is a moment before the reply when the AI seems to be "thinking." People who want to know what actually takes place during that moment can watch a 5-minute walkthrough of the mechanics under the hood. Claude Academy hosts this video tutorial under the title "What happens when you talk to AI?"